**Timing the work that happens inside a Claude request**

Some steps of a Claude request run on Anthropic's side: a model run, a server-side tool call such as `web_search`, a context compaction, or a turn of a Managed Agents session. In an OpenTelemetry trace, each of these steps appears as a span of kind INTERNAL, while the request itself appears with kind SERVER. These records are the API spans, produced by the Claude API and offered only there. As a beta feature (status as of October 13, 2026), they can change names and attributes between versions.